**Public sharing of an artifact**

Public sharing gives a Claude Code artifact, the interactive page a session publishes to claude.ai, a link that anyone on the internet can open. Viewers don't need to sign in to claude.ai. Artifacts are available on Pro, Max, Ultra, Team, and Enterprise plans, and on Team and Enterprise plans public sharing is under the control of an Owner.